Container management is the one utility with an availability caveat in `cloud` environments of Claude Managed Agents (beta): `docker` has limited availability. The rest of the routine toolkit is simply pre-installed. Comparing files uses `diff` and `patch`; editing uses `nano` or `vim`; text processing uses `grep`, `awk` and `sed`; quick searches use ripgrep (`rg`). Builds rely on `cmake` and `make`, archives on `unzip`, `zip` and `tar`, YAML and JSON on `yq` and `jq`, HTTP requests on `wget` and `curl`, multiplexed terminals on `tmux`, and version control on `git`.